**The Windsor.ai YouTube plugin has a "Verified" badge. That means Anthropic checked who the developer is, right?**

That's correct. In the Claude marketplace, Windsor.ai for YouTube & Video is listed with the developer tier "Verified". Verified plugins come from developers whose identity Anthropic has verified, and for this plugin the developer is Windsor.ai. The label describes the developer's identity. The plugin itself is a read-only tool that brings YouTube channel analytics, such as views, watch time and audience data, into Claude through Windsor.ai.